The `add` method under `client.beta.organization.rbac_groups.members` puts a Claude Enterprise member into a group from the Python SDK. It takes the group ID and a `user_id`, and returns `user_id` and `rbac_group_id`. For incident response, provision an incident-responders group ahead of time, with a custom role that grants the broader access. Add the member when they need that access, and keep them in the group only for the duration of the incident.

```python
client = anthropic.Anthropic()

member = client.beta.organization.rbac_groups.members.add(
    "rbac_group_01UvWxYzAbCdEfGhIjKlMn", user_id="user_01AbCdEfGh"
)

print(f"user_id: {member.user_id}")
print(f"rbac_group_id: {member.rbac_group_id}")
```